The `/pre-meeting` skill of Claude for Financial Advisors says that an advisor's "you choose" does not count as naming a proxy, the security that stands in for a position the analytics platform's search could not resolve. Picking a stand-in is a selection judgment the skill doesn't make. Claude is told to put the choice back: what the security search returned, what each candidate is, and that excluding the position needs no pick. If pressed again, it says so plainly and asks again. The position stays unresolved until the advisor names a security or excludes it.